A head librarian is deciding whether to suggest Claude to patrons. Before she does, she wants to know whether anyone checks how often it invents answers, and what exactly gets measured.

Anthropic regularly tests Claude with thousands of questions specifically designed to trip it up. They cover obscure facts, niche topics and questions whose truthful answer is "I don't know." The tests target hallucinations, meaning errors in which the model makes something up, and they measure things such as:

- how often Claude correctly says it is unsure
- whether it makes up citations or statistics
- how often it hedges appropriately versus stating something false with confidence

Anthropic uses the results to catch problems and track progress. The librarian can describe this testing to patrons, and add that Anthropic does not consider hallucination solved, so citations still need checking.